Giving a Claude Managed Agents session an instruction such as "Review the auth module" means wrapping the words in a text block, placing that block in an event of type `user.message`, and addressing the event to the session's ID. Ruby already has `Kernel#send`, so the SDK's beta method carries an underscore: `client.beta.sessions.events.send_`.

```ruby
message = {
  type: "user.message",
  content: [{type: "text", text: "Review the auth module"}]
}
client.beta.sessions.events.send_(session.id, events: [message])
```